**I've pasted Claude's values into OneLogin, so that direction is done. How does Claude learn about our OneLogin side? Is there something I hand back?**

Yes, you hand back a metadata download. Open the Claude application in the OneLogin Admin portal, go to its SSO tab, and download the Issuer URL metadata. Then switch to the WorkOS setup flow, the single sign-on (SSO) setup inside your Claude organization's settings, and upload the metadata when the flow prompts you for it. That upload gives Claude the details of OneLogin as your identity provider. The step is part of SAML configuration for Claude Team plans, Enterprise plans, and Console organizations with a parent organization.